**Signed git commits fail when Claude runs them in a Code session on my Mac (Claude Desktop, Claude for Government). My key lives in an SSH agent. Why?**

Git reaches the agent through a local socket, and a command inside the Code session sandbox cannot reach an agent that way. A hardware-backed key manager has the same problem. On macOS, you can list the agent's socket path under `sandbox.network.allowUnixSockets` in your Claude Code settings file. The command then works and stays inside the sandbox. Weigh the cost first: the access isn't limited to git, because every sandboxed command in your Code sessions can then ask the agent to sign or authenticate.